**An inbox filter isn't a monitor**

Sam runs the backend for a sports-league scheduling tool. His plan for catching storage trouble is a mail rule that forwards anything from Anthropic to his phone, plus a weekly glance at the Claude Console.

Neither will reliably warn him. For customer-owned storage in Enterprise Frontier Safeguards (EFS, in beta) on Claude Platform, don't depend on an email or on the bucket's status. Watch for new objects under `slab/`, where Sealed Safety Data arrives. Sam schedules this listing of his Cloud Storage bucket and alerts himself when requests continue but nothing new appears:

```bash
gcloud storage ls gs://<bucket_name>/<organization_id>/safeguards-data/slab/
```

On noticing a failure, he restores the bucket and tells his Anthropic account team as soon as he can. Data from a failed write can be lost if the bucket isn't restored within about 46 hours of the request.